**Q: Chamfer timing in quote-build: nominal tool diameter or something else?**

A: Never the nominal diameter. For chamfers and small features, the quote-build skill in the Claude for Manufacturing plugin uses either the effective cutting diameter or the plant's fixed feed. The skill numbers this as rule 7.7. The chamfer rule applies in both ways of deriving hours from geometry: the CAM path, which times toolpaths in Fusion, and the feature path, which calculates cut time from the plant's cutting data. A feed at nominal diameter is also one of the drivers the skill lists as able to explain a flagged variance between two hour estimates for the same operation.